**Q: I'm writing error handling for organization invites in the Claude API. I figured each invite error gets its own HTTP status, so I can just switch on the status code. Correct?**

A: No. The four error codes documented for the organization Invites resource all share HTTP status 400, so the status alone can't tell them apart. Switch on the `error_code` value instead:

- `already_member`: the address belongs to a user already in the organization.
- `cannot_invite_emails_with_unverified_domains`: the domain is not among the verified domains of the organization's parent organization.
- `email_domain_not_allowed`: invites are restricted to an allowed list of domains, and that list is empty or lacks this domain.
- `invite_already_exists`: the address already has a pending invite.